A regional director at a large advisory firm sees a pattern. His advisors know clients' balances, but what they know about clients' lives sits scattered across different places and rarely reaches the analysis.

Mark Gilbert, CEO and Co-founder of Zocks, described this problem on Anthropic's Claude for Financial Advisors page: "Good financial advice depends on knowing what's going on in a client's life, not just what's in their accounts."

Gilbert said the expanded collaboration between Claude and Zocks brings together data and personal client context that used to be fragmented across sources and systems. As a result, he said, every task and analysis through Claude is now grounded in a more complete understanding of the client. He added a point that bears on the director's firm: the collaboration gives enterprise firms greater flexibility to build AI workflows around how their advisors actually work.